Expiry dates for Claude Enterprise MCP tunnel credentials are found in one of three places, depending on the credential and the certificate option. The connect token's date is on the tunnel's page in claude.ai for every option. With a setup token or **Your own CA**, the date of the certificate authority (CA) is also on that page, while the server certificate's date lives in your install. With **Your own server certificate**, you are the one who sets the dates for both the server certificate and its CA.